**Q: Before Claude starts designing in Wonder, I'd like it to have some background. Which tools in the plugin are about context or general information?**

The Wonder plugin in the Claude marketplace, which connects Claude to a design canvas it can read and write to, lists six tools of that kind. Two are named for information: `get_basic_info` and `get_wonder_info`. Two carry "design" in the name: `get_design_context` and `get_design_guidelines`. The remaining two are `get_additional_context` and `get_skills`. All six begin with `get_`, although that prefix is not unique to them, since `get_artboards`, `get_element_code` and `get_element_tree` share it. Wonder's listing names these tools without describing what each one returns.